A cost limit per task, in Claude API latency work, caps how much more an application may spend on each completed task in exchange for speed. It matters because some latency levers, such as fast mode, cost more money. The limit is separate from a budget for measuring, which pays only for timing runs. When the user has neither named a per-task limit nor said "speed at any price", `/claude-api latency-optimize` works under a limit of no extra cost.